# Decision guide: will Resumable Messages work for my request?

Resumable Messages let a long Claude response pause, hand back a resumption token and finish in a later request. The feature is in beta and covers select models. Three questions help you judge the fit.

**Is your model supported?** On the Claude API, support covers Claude Opus 4.8 and the Claude 5 and later models. A cloud platform might offer a shorter list. The Claude API, Claude Models on Google Cloud (both Anthropic managed and Google managed) and Microsoft Foundry (hosted on Anthropic) share this beta list for the Messages API:

| Family | Versions |
| --- | --- |
| Claude Fable | 5.2, 5.1, 5 |
| Claude Mythos | 5.2, 5.1, 5 |
| Claude Opus | 5.6, 5.5, 5, 4.8 |
| Claude Sonnet | 5.6, 5.5, 5 |
| Claude Haiku | 5.5 |

With an earlier model on the Claude API, the request is accepted. The only place such a model can pause, though, is directly after a server tool call or a server tool result.

**Does the request use a strict tool or an output format?** Requests like these have fewer points at which they can pause. Plan for a stop that comes with no token.

**Does the budget cover repeated input?** Every resuming request counts the output produced earlier in the turn as input. A turn that pauses often therefore pays for its earlier output as input on each continuation.